Ben, an operations coordinator, sees Claude move files around in a colleague's Google Drive. He asks Claude to update a file in his own Microsoft 365 storage, and it can't.

Both of them use connectors in Claude Cowork, the links that let Claude reach into other apps, and cloud connectors differ in what they allow. Some are limited to reading and searching. Others can act on files: the Google Drive connector can create, share, move and trash files, while the M365 connector can create and update files when its write tools are on for the account.

Ben's update therefore depends on whether those write tools are on for his account. To confirm what any connector can do, he checks its description when he enables it.